A Zoom meeting falls back from HD to standard definition when a third person switches on video. The reason is a cap of two video participants, which applies equally to 720p and 1080p. The partner-built Zoom plugin for Claude records this cap in its HD video resolution guide as an account requirement for Group HD, and it concerns Zoom Meetings rather than the Zoom SDKs.